The Levels connector logs more than meals from a Claude chat. It can also record exercise, sleep, weight, water, mindful time, basal body temperature, menstrual flow and notes. These entries go to Levels, a service that connects a user's continuous glucose monitor, food logs and lab results. The connector appears in the Claude marketplace at claude.com/marketplace/plugins/levels.